**`classifierContext` from Agent SDK TypeScript callbacks**

An application embedding Claude Code can register a `PostToolUse` hook as an in-process Agent SDK callback in TypeScript and return `classifierContext`, a note for the auto mode classifier (v2.1.236 or later). If the note is returned during the live session, the classifier may weigh a user statement relayed in it as user intent. The statement can satisfy a consent requirement that the classifier would accept from a user's message, but it never lifts a block that the user's own message couldn't lift. Notes restored after a session resumes are unverified, as is a note combined with one from a hook configured in Claude Code.